**Why a developer logs out before getting a Console API key in Claude Code**

On a machine where `forceLoginOrgUUID` is deployed, Claude Code refuses a session if it finds an Anthropic profile and an API key together. A keyless Claude Console sign-in is stored as a profile, so it has to be removed before the key is created. The developer therefore logs out first and then logs in to Console again, and that new login creates the API key. A profile that came from `ant auth login` is cleared with `ant auth logout`, while a keyless sign-in is cleared by running `claude auth logout` in the shell.